`zoom-general`, `zoom-oauth`, `zoom-rest-api` and `zoom-webhooks` form the four-skill chain that the Zoom plugin for Claude prescribes in its "Meeting + Webhooks + OAuth Refresh Orchestration" guide. Each skill has one role, in this order:

1. `zoom-general` classifies the request.
2. `zoom-oauth` handles token brokerage and refresh control.
3. `zoom-rest-api` creates the meeting.
4. `zoom-webhooks` receives real-time updates.

The chain applies when meeting creation, webhook handling and OAuth token refresh are combined in one solution.